To get a diagnosis of a slow Claude API application with the files left untouched, give the subcommand no request. The reply locates the wait using the calling code and any timing logs, then outlines two or three suitable changes with their risks and the cost of timing them. To get edits as well, add words like "make it faster"; paid changes still wait for a cost limit that covers them. Both behaviors belong to `/claude-api latency-optimize`.